**Decision guide: which CAs may be revoked when an MCP tunnel install leaves?**

When one install (one cluster's or host's copy of the tunnel stack) is removed from a Claude Enterprise MCP tunnel, its certificate authority (CA) may still be needed elsewhere. A wrong choice has an immediate cost: once a CA is revoked, requests fail on any install still using it, and they keep failing until an Owner adds the CA again or you replace it.

**Build the list first.** Print the CA fingerprint of each install of the tunnel. Stopped installs count, and so do installs that share a cluster or host. On Helm, use each install's name and cluster context. On Docker Compose, use each install's deployment directory.

**Adjust the list for special cases.**

- *Is the install an added Docker Compose host?* It uses the certificate of a first host, the one set up first. Record every fingerprint of that first host against it.
- *Is the install partway through a CA replacement?* Record the old CA's fingerprint from your own records, plus any new fingerprint that the command prints.
- *Did you return to an old CA, or does an install print nothing?* A CA can still be served in either case, so record it too.

**Then decide for each fingerprint of the departing install.**

| Situation | Action |
| --- | --- |
| Recorded for a remaining install or added host | Leave it |
| A new CA that one of them still has to move to | Leave it |
| Neither of these | Give it to the Owner |

The Owner matches the fingerprints you hand over and revokes them under **Certificates**.